Dmitri supports a warehouse team whose new channel just tried to reach an internal system through the Claude Tag gateway sample and was refused. He wants to grant access but does not know the caller's identifier.

The refusal supplies it. In anthropics/claude-tag-wif-gateway-sample, the authorization log records the subject of every request whose token verified, including requests rejected as unmapped. An unknown agent's first request gets a 403, and its full subject lands in the log.

The log can also show agents of other organizations, so Dmitri compares the subject with the Subject prefix in the **Connect a gateway** dialog in Claude Tag admin settings, which has the form `wimse://identity.anthropic.com/org/<YOUR_ORG_ID>/agent/`. He copies it into `config.yaml` only if it starts with that prefix, and never adds a subject with any other prefix. Subjects he pinned from the log earlier get the same check, and any that do not match are removed.